Orders for a custom-embroidery shop arrive at all hours, and its TypeScript developer wants a Claude agent to convert artwork with command-line tools on the shop's own machine, with no one starting a job by hand. Claude Managed Agents covers this with a self-hosted environment, in which Anthropic runs the agent loop and the shop's process executes the tools. The TypeScript SDK's beta helper `EnvironmentWorker` polls for work, and `.run()` loops until cancelled. The environment key serves as the client's `authToken`, and an `AbortController` turns SIGTERM or SIGINT into cancellation.

```typescript
import Anthropic from "@anthropic-ai/sdk";
import { EnvironmentWorker } from "@anthropic-ai/sdk/helpers/beta/environments";

const environmentKey = process.env.ANTHROPIC_ENVIRONMENT_KEY!;
const environmentId = process.env.ANTHROPIC_ENVIRONMENT_ID!;
const client = new Anthropic({ authToken: environmentKey });
const ctrl = new AbortController();
process.once("SIGTERM", () => ctrl.abort());
process.once("SIGINT", () => ctrl.abort());

await new EnvironmentWorker({
  client,
  environmentId,
  environmentKey,
  workdir: "/workspace",
  signal: ctrl.signal
}).run();
```

The host needs Node.js 22+, `/bin/bash`, and `unzip` and `tar` on `PATH`.